`system` is the argument of `client.beta.agents.create` that carries an agent's system prompt in Claude Managed Agents (Python SDK, `beta` namespace). It sits beside `name`, `model` and `tools`. The `tools` list is not limited to one kind of entry: the built-in `agent_toolset_20260401` toolset and custom tools can appear together. Agents are persistent, so this call belongs in setup code, with the returned ID stored for later sessions.

```python
agent = client.beta.agents.create(
    name="Code Reviewer",
    model="claude-opus-5-6",
    system="You are a senior code reviewer.",
    tools=[
        {
            "type": "agent_toolset_20260401",
            "default_config": {"permission_policy": {"type": "auto"}},
            "configs": [
                {"name": "web_fetch", "enabled": False},
                {"name": "web_search", "enabled": False},
            ],
        },
        {
            "type": "custom",
            "name": "run_tests",
            "description": "Run the test suite",
            "input_schema": {
                "type": "object",
                "properties": {
                    "test_path": {"type": "string", "description": "Path to test file"}
                },
                "required": ["test_path"],
            },
            "permission_policy": {"type": "auto"},
        },
    ],
)
```